A meeting notes service has just switched its Claude API calls to the setup that won its latency tuning. The eval showed a shorter wait at the 95th percentile, which was the percentile the team chose to optimize. A teammate proposes closing the ticket on the strength of that number, perhaps after a glance at the average on a dashboard.

One step of the measured latency search remains. This search weighs many changes on an eval and reports seconds at a chosen percentile from a final fresh pass. After cutover to the chosen configuration, the production timing logs are checked at that same chosen percentile.

The team therefore opens the production timing logs for the notes workload and reads the 95th percentile, the same measure that the search reported for the result and the baseline.